**The "archived" errors under `paused_reason.error.error`**

`agent_archived_error`, `environment_archived_error`, `memory_store_archived_error`, `vault_archived_error` and `workspace_archived_error` are the five "archived" error variants in the `anthropic_beta_deployment` data source of the Anthropic Terraform provider. They are nested under `paused_reason.error.error`, the attribute that holds the failed run's error when a Claude Managed Agents deployment is paused because of an error. That attribute has 14 variants in total.

```text
paused_reason.error.error.agent_archived_error
paused_reason.error.error.environment_archived_error
paused_reason.error.error.memory_store_archived_error
paused_reason.error.error.vault_archived_error
paused_reason.error.error.workspace_archived_error
```